The escalation template in notify-templates, a skill of the StockPilot inventory-agent workshop, is labeled for cases where human review is needed. It starts with `:octagonal_sign: *Review needed*` and the SKU. Three lines follow: the recommended quantity with a confidence value in parentheses, a comma-separated list of flags, and a reason.

```
:octagonal_sign: *Review needed* — {{sku}}
Recommended qty: {{qty}} (confidence {{confidence}})
Flags: {{flags_csv}}
Reason: {{reason}}
```